**Different phrasing, same verdict**

An answer about Voyage embedding similarity presented its points in a slightly different order than the reference and added explanation, yet it was marked correct. Another answer, on Claude's enterprise capabilities, was more detailed than the reference and also passed. Both succeeded because they kept every critical point and contradicted nothing. Rewording, reordering and added detail carried no penalty under this approach, which looks at meaning alone. These verdicts came from Claude 3.5 Sonnet, acting as the judge in the recorded end-to-end evaluation of the Claude Cookbook's Retrieval Augmented Generation guide, published July 2, 2024.